**Turning a local directory into a published skill with Terraform**

Say the frontmatter of your `SKILL.md` has the `name` `report-style`. The skill's top-level folder must then be called `report-style`, with `SKILL.md` directly inside it and all other paths under that folder. The Anthropic Terraform provider publishes the set through `anthropic_skill`, using one `file` block per file:

```hcl
file {
  path   = "report-style/SKILL.md"
  source = "skills/report-style/SKILL.md"
}

file {
  path   = "report-style/logo.png"
  source = "skills/report-style/logo.png"
}
```

`source` reads from disk and handles binary files. `content` is the inline-text alternative, and a block uses one of the two, never both.